A university lecturer who teaches entrepreneurship wants a real case for her students about someone outside engineering who built and launched a product with an AI coding tool. One fitting example is an article that Anthropic published on claude.com on May 1, 2026, titled "How a non-technical project manager built and shipped a stress management app with Claude Code in six weeks."

The article belongs to Anthropic's series "Day zero: founder stories," which profiles the builders behind startups. Its subject is Kostiantyn Vlasenko of Ukraine, a winner of the Claude Opus 4.6 Hackathon and the creator of Respiro, an iOS app for stress management. She can assign it as short reading, since it lists a reading time of 8 minutes, and students can follow Vlasenko's path from having never written code to a live App Store product.